With a customer-managed encryption key (CMEK), Anthropic encrypts certain data in Claude using a key that the organization provisioned. A team's chats, projects, and files are examples of the data it covers. The coverage is described as certain data, and the full account of what is encrypted appears on the "Customer-managed encryption keys" page in the Claude API Docs. CMEK is an optional feature for eligible organizations on Enterprise plans and the Claude Platform.